**Signing key rotation for workload authorization grants**

Key rotation is something Anthropic performs on the keys that sign Claude Managed Agents workload authorization grants. A grant is a short-lived JWT that identifies an agent and its organization, and the `kid` in its header names the signing key. An authorization server should refresh its key set on two triggers: regularly, and whenever a grant arrives with a `kid` it doesn't recognize. Workload authorization grants are in beta and available by request.